**When to omit a response from `messages`**

Some responses shouldn't be sent back to the Claude Messages API in an async tool loop. The case arises when a response holds a `server_tool_use` or `mcp_tool_use` block that never got its result, and the response neither paused nor stopped for tool use. Build the next request's `messages` without it. In terms of `stop_reason`, this covers any value besides `pause_turn` and `tool_use`, such as `max_tokens`.